**`any` and `tool` under adaptive thinking**

`any` and `tool` are the `tool_choice` values that force Claude to call a tool. The Claude API accepts them together with adaptive thinking, the thinking type in which Claude reasons when the request calls for it. The cost is the reasoning itself: the response begins with the tool call and includes no thinking block. One exception applies. Models that don't support forced tool use reject it on every request, so neither value works there.